**Turning retrieved numbers into insights with Claude**

Twelve quarters of revenue and margin figures do not yet say whether profitability is improving or which segment is driving growth. To answer such questions, a user asks Claude to run calculations on the data, compare figures against each other and look for patterns. The results are trends, computed metrics and insights that can support a decision. This interpretive step is the Analyze phase, the middle stage of the Retrieve, Analyze, Create approach to financial analysis in Claude.